Five kinds of credential can be in the cluster after a Helm install of a Claude Enterprise MCP tunnel, and each has its own Kubernetes Secret. A Secret's name changes when you replace a connect token or your own certificate authority (CA), so check the cluster for the actual names during a compromise cleanup.

| Credential | Secret |
| --- | --- |
| Setup token | `tunnel-setup` |
| Connect token | `tunnel-connect` |
| Your own server certificate | `tunnel-tls` |
| Your own CA | `tunnel-ca` |
| CA and server certificate stored by setup | `mcp-tunnel` |